A hiking trip planner got `thread_not_found` while delivering a terrain analysis, rebuilt the thread, and succeeded. Twenty minutes later, the next analysis failed the same way, and the developer suspects a bug in the recovery code.

Both outcomes match how message threads in the Claude Messages API treat async tools. The replay worked because a create request, the one that starts a thread, accepts every result that a request without `thread` accepts. Replaying the conversation from the app's own copy with the result included gets that result through.

The repair may be temporary. The new thread can expire too, and on some threads each request with a later result returns the 404 error again. Recovery must therefore be repeatable for every late result, meaning each outcome sent after a call's first result. If most late results would outlive the short-lived thread, the planner should send the conversation without `thread`.